**Q: Server-side fallback on the Claude API: first model refuses right away, zero output. Charged or not?**

It depends on the refusal's category. With server-side fallback, the beta feature that retries a refused request on another model, an attempt that declines before writing anything is billed only when the refusal belongs to one of the billed categories. Outside those categories, that attempt costs nothing. You can find the category in `trigger.category` on the `fallback` block that follows the declined attempt.

Two other kinds of attempt are never billed. One is an attempt that sticky routing skipped, which is how the API bypasses the first model on later turns when you keep sending `fallbacks`. The other is an attempt that couldn't start.